Fin, Anthropic's AI support agent, is the support channel for non-owner members of Claude Team plans and for non-Admin members of Claude Console organizations. Human specialist support is not directly available to those seat types. If Fin cannot find a resolution and the issue has to be escalated to the human team, the account's Primary Owner, Owner or Console Admin can reach out on the member's behalf.